"Cheap first pass, middle first pass, or full strength throughout?" That is the choice facing a developer whose bot patches open-source libraries with Claude Opus 5.5 and verifies each patch with the library's tests.

The control is the effort parameter, which sets how much the model thinks, calls tools, and verifies its work. Anthropic computed three policies from Claude Opus 5.5 runs on a subset of the SWE-bench Pro coding benchmark, counting the failed cheap attempts in the re-run costs:

| Policy | Tasks solved | Cost per task |
| --- | --- | --- |
| `low`, failures re-run at `high` | About 97% | About $0.17 USD |
| `medium`, failures re-run at `high` | About 97% | About $0.24 USD |
| Everything at `high` | 95.3% | $0.29 USD |

At `low`, 13% of tasks failed the first pass. Starting there was the cheapest policy. It depends on tests that catch bad patches, and each first-pass failure takes two runs of time.